Sixty-four lowercase hexadecimal characters make up the SHA-256 hash that the Claude API reports for the bytes of an eligibility list version's file, in a string field named `sha256`. Beside it, `size_bytes` states how many bytes long the file is, as an int32 number. A compressed transfer is not what these figures measure; they refer to the file itself. The beta object that carries both fields is `BetaEligibilityListFile`.

```
BetaEligibilityListFile object
  sha256: string
  size_bytes: number   (format: int32)
```